A game developer's Claude Code plugin reads a setting that says which engine version to target. To test it, she put `ENGINE_VERSION` into her test case, and the run failed.

`claude plugin eval`, available in Claude Code v2.1.269 or later, restricts variable names. A case's `env` field, default `{}`, sets extra environment variables for the child session, the Claude Code process in which the agent under test runs. Every key must match `EVAL_[A-Z0-9_]*`: the prefix `EVAL_` followed by capital letters, digits, or underscores. Any other key fails the run.

Renaming the key in `prompt.md` fixes it:

```markdown
---
env:
  EVAL_ENGINE_VERSION: "5"
---
Set up a new level script for this project.
```

Her plugin then has to read `EVAL_ENGINE_VERSION`, since that's the name the session receives.